Does it matter which step comes first, or that none gets left out? If the answer to either question is yes, break your instructions to Claude into separate steps. Reviewing a pull request by reading the change, then checking the tests, then writing a summary is one such task. For current Claude models (Claude 4.6 and later, plus Claude Haiku 4.5), Anthropic's prompting best practices recommend presenting these as sequential steps, using either numbered lists or bullet points.